**Q: My plan is a compaction trigger of 99,000 so Claude Haiku 5.5 stays just under its 100,000-token price line. Clever or not?**

That margin is too thin if your turns are large. Threshold compaction on the Messages API writes its summary from the prompt that has already reached the trigger, so that prompt can sit above the number you chose.

In Anthropic's October 21, 2026 test on Claude Haiku 5.5, with 10,000-token user turns, the summary was written from the triggering prompt plus 44 more tokens. Together they ran as much as 7,269 tokens past the trigger. The same overshoot on 99,000 would land above 100,000, at long context prices. A 90,000 trigger left enough room in that test: the largest prompt was 97,269 tokens.